**Why your own computer is grayed out**

Kofi, a newly hired backend developer, opens the Code tab in the Claude desktop app and can't select his own laptop. The entry is gray, and each new session points at a remote host instead.

His organization has set the managed setting `disableDesktopLocalSessions` to `true`, which turns off Code sessions that run on the device (Claude Desktop v1.37937.0 or later). In the environment selector, the entry for the user's computer becomes grayed out and unselectable, with the tooltip **Disabled by your organization**. New sessions default to the first SSH connection if one is configured, which is the remote host Kofi sees.

On Windows, the WSL entry is grayed out the same way, though whether WSL sessions run on a managed device at all is governed separately. Kofi can keep working through an SSH session to another host.